**The `output-300k-2026-03-24` beta header**

`output-300k-2026-03-24` is a beta header that raises the output limit for batch requests on Claude Opus 5.5. It has no effect on Claude Opus 5.6. On that model, a request whose `max_tokens` exceeds the standard limit returns an error even when the header is sent. The parameter is spelled `maxTokens` in Java and PHP and `MaxTokens` in C# and Go. If you send the header, keep batch output within the standard limit when you move to Claude Opus 5.6.